**Worked example: exit codes for a Python command-line tool that calls the Claude API**

A scheduler runs a summarizing tool every night and decides from the exit code whether to run it again. The tool uses the Anthropic Python SDK, so each outcome is read from a typed exception class, which is the supported way to identify an error. Matching on message strings is avoided.

```python
def run(client, request):
    try:
        client.messages.create(**request)
        return 0
    except anthropic.NotFoundError:
        return 2
    except anthropic.RateLimitError:
        return 3
    except anthropic.InternalServerError:
        return 3
    except anthropic.APIStatusError as e:
        print(e.status_code, e.message)
        return 4
    except anthropic.APIConnectionError:
        return 3
```

Code 2 marks a 404, such as a typo in a model ID like `claude-opus-5-6`. Code 3 tells the scheduler to back off and try again, and it covers a 429, a status of 500 or higher, and a network failure. A 429 that comes from a monthly spend cap is not retryable, so reruns should be limited. Code 4 comes from `APIStatusError`, which catches any other non-2xx HTTP response and exposes `e.status_code` and `e.message`.

The clauses go from specific to general, keeping retryable and non-retryable failures apart. `APIConnectionError` can sit last because in Python it is a sibling of the status-error class. A TypeScript version must test it before `APIError`, its parent there: `NotFoundError`, `RateLimitError`, `APIConnectionError`, `APIError`.

The first two names carry over unchanged to TypeScript and Ruby. Java and PHP spell them `NotFoundException` and `RateLimitException`, while C# has `AnthropicNotFoundException` and `AnthropicRateLimitException`.